**`created_at` in an RBAC Group summary**

`created_at` is an RFC 3339 timestamp in the RBAC Group summaries of the Claude Code Managed Settings API (beta, Claude Enterprise organizations only). It records when the settings document that the group uses was first stored. Two caveats follow: the value can be earlier than the moment the group got its settings, and it changes if the group gets a different document.

```json
"created_at": "2019-12-27T18:11:19.117Z"
```